**Q: I'm new to crypto. Why would an exchange like Coinbase need AI for customer support in the first place?**

Coinbase faced unpredictable spikes in both trading volume and customer inquiries, according to Anthropic's case study on the company's use of Claude. It needed a flexible AI solution that could automate routine inquiries, assist human agents, improve help center functionality, scale rapidly to handle demand surges, and maintain strict security and compliance standards.

Varsha Mahadevan, Senior Engineering Manager at Coinbase, tied this to the unpredictable nature of the crypto economy: "Traffic patterns are volatile, with sudden and intense spikes in activity. This demanded a solution that prioritized high availability to handle these surges seamlessly."